Why does "write in short sentences, because the readers are learning English" tend to serve better than "write in short sentences"? The longer version tells the model what the developer is trying to achieve. Current Claude models (Claude 4.6 and later, plus Claude Haiku 4.5) can generalize from such an explanation, and knowing the goal can help them deliver more targeted responses. In prompt engineering for the Claude API, this technique is called adding context: providing the background or motivation behind an instruction together with the instruction itself.